**Writing a design doc for our Claude Fable 5.2 move. Does Anthropic describe `drop_block` as a long-term setting?**

No. The Claude Fable 5.2 migration guide calls it a stopgap, and your doc should describe it the same way. `drop_block` is the opt-in behavior in which the Claude API drops a `thinking` block that no longer matches the conversation instead of returning the default 400 error from the preserved-thinking check. It stops the errors, but the reasoning is silently lost, and although dropped blocks aren't billed, Claude Fable 5.2 re-creates what it can't read, which can increase output tokens. The lasting work is to identify which edits to earlier turns, the system prompt or the tool list cause the mismatches and address those.